A program built on Claude's Messages API can tell whether the model finished on its own or stopped to call tools by reading one response field. When the model calls a tool, or more than one, the response carries `"stop_reason": "tool_use"`. When it instead arrives at a natural stopping point, the response carries `"stop_reason": "end_turn"`. Both are among the eight values that `stop_reason` can hold in a response from `POST /v1/messages`.